**The `citations` array versus the `citations` setting (Claude API `2026-10-21`)**

`citations` has two uses in Claude API requests, and version `2026-10-21` treats them differently. As an array on a `text` block, it must not be non-empty in a `user` message, including `text` blocks inside `search_result` blocks; such a request returns a 400 error until `citations` is removed. On `text` blocks in `assistant` messages the array remains valid. As a setting on documents and search results, it is also still accepted:

```json
"citations": {"enabled": true}
```